**Our key was set up to cover all the linked organizations under our parent. How do I look at a Plugin version that lives in one of the child orgs?**

Add the optional `organization_id` query parameter to the Get Plugin Version request. It works this way for a key with the `read:org_audit` or `read:compliance_org_data` scope that was created for all of a parent organization's linked organizations. The endpoint then reads the named child of that parent in place of the organization where the key was created. Identify the child by its UUID or its `org_`-prefixed ID. The `read:compliance_org_data` scope counts only while the Compliance API is enabled, and the Plugins API serves Claude Enterprise organizations only, excluding those with HIPAA readiness enabled.

```bash
curl "https://api.anthropic.com/v1/organizations/plugins/$PLUGIN_ID/versions/latest?organization_id=$ORG_ID" \
    -H 'anthropic-version: 2026-10-21' \
    -H "Authorization: Bearer $ANTHROPIC_API_KEY"
```